**Getting team rules into cloud runs of a single repository**

Marcus leads a mobile team whose app lives in one repository. He wants the same permission rules to hold when teammates hand tasks to Claude Code in the cloud, and so far he has been repeating them in each prompt.

The shared project settings file, `.claude/settings.json`, fits this need. It sits in the project's `.claude` folder and travels with the repository once it is committed. A Claude Code cloud session works on a fresh clone and reads the file under two conditions: the session began with exactly one repository, and nobody has added another since. Marcus writes the settings into `.claude/settings.json` and commits the file, and they apply in sessions that meet those conditions.

One exception matters. Some cloud sessions load less of the file; a project's cloud threads, for example, apply none of its permission rules, hooks, or `env` values.